**My Claude Code Desktop sidebar used to list scheduled tasks right among my sessions. I figured that got removed. Did it?**

The **Scheduled** group still exists, but how you see it depends on your layout. In the earlier layout, the group sits in the session list with nothing to turn on. In the current layout you have to show it: open the **Group and sort** menu, select **Show**, then select **Scheduled**. It starts collapsed, so click its heading to expand it.

The group has one row per task. Clicking a row opens the session from that task's latest run. For an older run, use the **History** list on the task's detail page.